**Question (puzzled):** While a database backup was running, a user dropped yesterday's "backup complete" output into the chat. `claude-opus-5-6` then tried the migration. My app never sent a result, so how?

**Answer:** With async tools on the Claude Messages API, the backup call stays open after your `status: "running"` answer until you send its late result. During that time Claude sometimes treats outside text in a `user` message as the running call's result, even though you send results only in `tool_result` blocks. A pasted log can trigger it, as you saw on `claude-opus-5-6`, and so can a message that your application relays.

Apply the same rule as for tool output: don't rely on Claude's reading of that text to hold a risky step back. Make the migration handler check your own backup record.